**Code review: which ID goes first in nested Managed Agents calls**

This change uses the beta Managed Agents API through the Anthropic TypeScript SDK. It touches session resources (items attached to a session) and credentials (items stored under a vault).

```ts
await client.beta.sessions.resources.create(sessionID, { ...params });   // 1
await client.beta.sessions.resources.update(sessionID, { ...params });   // 2
await client.beta.vaults.credentials.create(vaultID, { ...params });     // 3
await client.beta.vaults.credentials.archive(vaultID, { ...params });    // 4
```

**Line 1, must fix.** Session resources are attached with `add`, not `create`. `add(sessionID, ...)` is POST /v1/sessions/{session_id}/resources and returns `BetaManagedAgentsFileResource`. The session ID is the right first argument here, as it is for `list`, the GET on that path that returns `BetaManagedAgentsSessionResourcesPageCursor`.

**Line 2, must fix.** Calls on a single resource lead with `resourceID`. That applies to `retrieve` (GET, `ResourceRetrieveResponse`), `update` (POST, `ResourceUpdateResponse`) and `delete` (DELETE, `BetaManagedAgentsDeleteSessionResource`), all on /v1/sessions/{session_id}/resources/{resource_id}.

**Line 3, correct.** Credentials do use `create`, with `vaultID` first. It sends POST /v1/vaults/{vault_id}/credentials and returns `BetaManagedAgentsCredential`. `list(vaultID, ...)` is the matching GET and returns `BetaManagedAgentsCredentialsPageCursor`.

**Line 4, must fix.** `archive` wants `credentialID`, and so do `retrieve`, `update` and `delete`. Those three are GET, POST and DELETE on /v1/vaults/{vault_id}/credentials/{credential_id}; `archive` is a POST to its `/archive` subpath. Only `delete` returns `BetaManagedAgentsDeletedCredential`, while the rest return `BetaManagedAgentsCredential`.

Suggested revision:

```ts
await client.beta.sessions.resources.add(sessionID, { ...params });
await client.beta.sessions.resources.update(resourceID, { ...params });
await client.beta.vaults.credentials.create(vaultID, { ...params });
await client.beta.vaults.credentials.archive(credentialID, { ...params });
```